**Warning about removals and open bugs in a slash command**

Three details tell users of a Claude Code slash command how to handle a flag that is being retired: when it was deprecated, when it will be removed, and its replacement. For an unresolved problem, the details are an issue number plus a workaround or a planned fix, as in these example entries:

```markdown
  - #123: Slow performance with large files (workaround: use --stream flag)
  - #456: Special characters in Windows (fix planned for v2.2.0)
```

The command-development skill in the plugin-dev plugin records both kinds of notice in its sample changelog comment, under the labels DEPRECATION WARNINGS and KNOWN ISSUES.